**`claude_project_id` and `tags` depend on the grouping**

`claude_project_id` and `tags` are row fields in Usage and Cost Analytics API reports by project and project tag (beta, header `analytics-usage-cost-2026-08-24`). The first is `null` on every row unless the request groups by it. The second is `null` on every row unless the request groups by a tag. If the grouping is right and values still appear missing throughout, check the spelling that your code uses: rows show the tag key as it's stored, and that is the spelling to read.